**Which key permission for a read-only plugin inventory script? It also has to download files.**

Give the Enterprise Admin API key the `read:plugins` scope. A scope is a permission attached to a key, and this one covers every `GET` endpoint of the Plugins API, which is available to Claude Enterprise organizations only. Your script can list plugins, versions, installation settings, shares and marketplaces. Archive downloads are included as well, through `GET /v1/organizations/plugins/{plugin_id}/versions/{version}/content`.

The scope also grants marketplace validation, the check you run on marketplace content before connecting it. Those two endpoints use `POST`, yet `read:plugins` is enough for them: `POST /v1/organizations/plugin_marketplaces/validate_repository` and `POST /v1/organizations/plugin_marketplaces/validate_archive`. Uploading, deleting or changing plugins takes a different scope, `write:plugins`.